**Two cache breakpoints for a growing conversation**

Samir's warranty chatbot opens with a long product manual and then accumulates messages. Both the manual and the earlier messages are identical from one turn to the next, and he doesn't want them reprocessed each time.

Prompt caching on the Claude API stops the same prefix from being reprocessed, and a multi-turn conversation can use two cache breakpoints, the points that mark how far the prompt is cached. Samir sets an explicit one at the end of the system prompt. The API places the second at the end of the message history when the request has a top-level `cache_control`. In Python, with `cached` as his helper that marks a block as a breakpoint:

```python
request = {
    "model": MODEL,
    "max_tokens": MAX_TOKENS,
    "system": [cached({"type": "text", "text": system})],
    "messages": history,
    "cache_control": {"type": "ephemeral"},
}
```